**Where plugin data goes when a declared marketplace takes over**

After a marketplace take-over from an undeclared source in Claude Code, options and secrets stay set aside until `claude plugin restore-set-aside`, and saved data stays set aside for `cleanupPeriodDays`. The declared marketplace also holds its name: no other source can add it, an entry from elsewhere is hidden from view, and the plugins it lists get reinstalled from it. All of this follows from changes in version 2.1.321 to the managed setting `extraKnownMarketplaces`.